**Header or body: which is authoritative for knowing that the Claude API dropped a thinking block?**

The body. The response field `input_transformations` is the contract for reporting dropped thinking blocks, meaning replayed reasoning that failed a preserved-thinking check and was removed. The diagnosis header is best-effort and unpublished, so it may not arrive. When it is absent, the drop still happened, and a monitor that reads only the header undercounts by every such case. Build alerting and metrics on `input_transformations`. The field depends on a beta: without `thinking-binding-controls-2026-08-01` the response has no `input_transformations` and drops are silent, which is no evidence of a clean history.